An answer, a report, a brief, a follow-up draft or a PDF are the forms of finished work that the Fireflies listing in the Claude marketplace says its assistant hands back. Sending a message, booking a meeting or updating a record in a connected app are actions the assistant takes, on the condition that the user asks for them. The assistant is Fred, the Fireflies AI assistant.